**Hitting the provider's limit before a session compacts**

When conversations in third-party (3P) Claude Desktop run into the provider's limit before compaction happens, the session may be undercounting tokens. Its count comes from the most recent response, and it falls short if the LLM gateway has dropped `cache_read_input_tokens` and `cache_creation_input_tokens`. Both fields belong to the provider's `usage` object, which the gateway is required to hand back without modification on each response.